**Finding the template file in Step 4**

To locate the template for a protocol's operations and statistics sections, Claude needs a file path, which may be a file of the form `assets/[name].md` or a location that the user supplied. Anthropic's clinical-trial-protocol skill (anthropics/healthcare) keeps that path in the `protocol_template` field of `waypoints/intervention_metadata.json`. A neighboring field, `template_source`, records the origin as `"directory"` or `"user_provided"`, and its role is limited to logging and debugging.